Addressing one particular version of an Agent Skill in a URL works differently depending on the Claude Skills API shape in use. Under the `skills-2025-10-02` beta header, the path contains an epoch-microsecond string. Without that header, it contains a version ID of the form `skver_...`. If you saved IDs starting with `skill_version_` during the beta, the current API accepts those as input too.